A translation service is onboarding a publisher that holds both its own bucket and its own key. The bucket is ready on Monday, but the publisher's infrastructure team won't finish the key until Thursday. The developer wants to know whether the whole setup must wait.

On Claude Platform, the setup is Enterprise Frontier Safeguards (EFS) in a linked workspace, a workspace tied to one customer's user profile. An Admin API request attaches the bucket and turns off Anthropic Human Review. For a customer who uses a key, the key can be attached in that same request or in a later one.

So she can attach the bucket on Monday and the key on Thursday, or do both together on Thursday. Either way, because this publisher uses a key, nothing is sent through the workspace until the key is attached, test requests included.